Someone registered to practice before the USPTO, but not licensed as an attorney, helps a client with a patent application and then gets a question about the client's logo. He wants to know how the ip-legal plugin in Anthropic's claude-for-legal repository treats those two conversations. According to its cold-start-interview skill, a registered patent agent's client communications on matters "reasonably necessary and incident" to the prosecution of patents before the USPTO carry the federal patent agent-client privilege recognized in *In re Queen's University at Kingston*. The skill says that privilege does not reach anything outside USPTO practice: trademark, copyright, open source (OSS), trade secret, contracts or general advice. On that account the logo question, a trademark matter, falls outside it. The skill describes this line as the actual scope of the privilege, not a cautious default.